A travel startup is planning an itinerary app for iOS 27 and asks two things before scheduling work: is the way of calling Claude through Apple's own session API stable yet, and does picking a different Claude model change the answer?

The integration is Apple Foundation Models support, delivered by the Claude for Foundation Models Swift package. It is in beta on every model. On the Claude API it is supported through the Messages API, with beta status, for all models. Choosing `claude-sonnet-5` or `claude-opus-5` therefore makes no difference to its status.

The package targets the Foundation Models server-side language model API introduced in the OS 27 betas, and APIs might change during the beta. The team needs Xcode 27 (beta) and iOS 27, macOS 27, visionOS 27 or watchOS 27, all of which are also in beta.